A count of 13 for a photo that shows 12 marbles is the kind of error a one-line question can produce. In an example from the Claude Academy course on Claude with Google Cloud's Vertex AI, the prompt was only "How many marbles are in this image?". A clear picture does not prevent such mistakes: with Claude's vision feature, simple prompts often lead to weak results, which makes good prompting technique critical.